An organization's OpenTelemetry collector can receive a developer's Google Cloud or Azure access token from Claude Code. Three things must be true. The developer runs Claude Code 2.1.345 or later, Claude Code uses the organization's in-app Workforce Identity or Entra ID sign-in rather than the developer's own credentials, and the admin has chosen to send the token. For as long as developers' own credentials are in use, no token arrives. The Enterprise Admin Console choice is **Reuse the inference credential**, a value of **Collector authentication**.